`agent_toolset_20260401` is the type that gives a Claude Managed Agents agent the pre-built Claude Agent tools. It is one of three kinds of entry in the agent's optional `tools` array, next to `mcp_toolset` for MCP tools and custom client-side tools. The array holds 256 entries at most. In the TypeScript SDK:

```ts
const agent = await client.beta.agents.create({
  name: "Coding Assistant",
  model: "claude-opus-5-6",
  tools: [
    {
      type: "agent_toolset_20260401",
      default_config: { permission_policy: { type: "auto" } },
    },
  ],
});
```